**I've got an ARM machine running Debian. I'm guessing the Claude Desktop Linux beta is x64 only, like a lot of early Linux builds, so I'm out of luck?**

That guess is mistaken. The Claude Desktop beta for Linux, announced by Anthropic on June 30, 2026, supports two processor architectures, x64 and arm64, and two distributions, Ubuntu and Debian. An arm64 machine running Debian falls within that list, and so does an x64 machine running Ubuntu. On a supported system you add Anthropic's apt repository and install the `claude-desktop` package, which gives you chat, Claude Cowork, and Claude Code in one app.